A developer looking for a way to delete a workspace with the Anthropic Python SDK will find no `delete` among the workspace resource's methods. What the resource offers is archiving: a POST to /v1/organizations/workspaces/{workspace_id}/archive that hands back the `Workspace` object. That operation is `archive`, called on `client.organization.workspaces` with the workspace's ID as the only argument.

```python
# client is the SDK client
workspaces = client.organization.workspaces
archived = workspaces.archive(workspace_id)  # returns Workspace
```